**Q: I run a one-lawyer shop. I assume the litigation-legal setup just gives solos a shortened version of the in-house questions?**

No. The `cold-start-interview` skill in the litigation-legal plugin from anthropics/claude-for-legal gives solo practitioners a dedicated path, and it tells Claude not to run the in-house path for them. Its stated reason is that reserves, ASC 450 and board-memo framing are not the right frame for a solo practice.

The solo path asks about your caseload, your contingency or retainer economics, client expectations, and SOL (statute of limitations) tracking. After those come the case-theory and brief-style sections, which the skill treats as applying to anyone who drafts.